**Attributing Claude Code usage to a person or an API key**

Claude Code actions can be performed by a user or through an API key, and the Claude API's usage report at `GET /v1/organizations/usage_report/claude_code` (beta) distinguishes the two. Users are identified by `email_address` and marked with the type `"user_actor"`. API keys are identified by `api_key_name` and marked `"api_actor"`. Code that groups usage by who did the work should check `type` first, since it determines which identifier is present. Both forms live in each record's `actor` field.